A tabletop-game publisher generates long campaign books with Claude. Calls asking for very large outputs in one piece used to be refused instantly. After a teammate added a time limit to the shared client, the refusals stopped and the calls began going out.

The change is a side effect of the `timeout` option in the Anthropic TypeScript SDK (`@anthropic-ai/sdk`). The SDK checks non-streaming Messages requests: if `max_tokens` is greater than 21,333, it estimates over 10 minutes, throws an `AnthropicError` and doesn't send the request. Any `timeout` value, on the client or on the request, turns that check off. Even `new Anthropic({ timeout: 60 * 1000 })` does so.

Setting a timeout to get around the check is for cases where you can't stream or lower `max_tokens`. The publisher can stream, so the recommended route is `client.messages.stream()` followed by `finalMessage()`.